To read a stored memory from a shell through `api.anthropic.com`, set `MEMORY_STORE_ID` to a `memstore_...` ID, `MEMORY_ID` to a `mem_...` ID, and `ANTHROPIC_API_KEY` to your key, then run this command:

```bash
curl https://api.anthropic.com/v1/memory_stores/$MEMORY_STORE_ID/memories/$MEMORY_ID \
    -H 'anthropic-version: 2026-10-21' \
    -H 'anthropic-beta: agent-memory-2026-07-22' \
    -H "Authorization: Bearer $ANTHROPIC_API_KEY"
```

The key travels in the `Authorization` header. What the command calls is the Claude API's beta Retrieve a Memory endpoint, which includes the memory's content by default.